A sales enablement lead is onboarding three new reps who keep asking what a contact's behavior actually means and how to open a conversation afterward. She wants one reference to point them to. The partner-built Common Room plugin, in Anthropic's knowledge-work-plugins GitHub repository, has one inside its contact-research skill: the Contact Signals Interpretation Guide, at `partner-built/common-room/skills/contact-research/references/contact-signals-guide.md`.

The guide sorts contact signals into three types. Activity signals cover things like email replies, meetings and product logins. Relationship signals cover patterns such as long silences or steady activity across channels. Job/professional signals cover job changes, promotions, title changes and team growth. Each signal is paired with an interpretation. Two more parts follow the tables: Spark persona classification, which lists five personas, and conversation starters, which describes a strong opener and gives two template examples.